**Question:** A colleague mentioned something called Reco while we were talking about add-ons for Claude. I assumed it was an unofficial thing passed around outside Anthropic's own channels. Is it actually listed anywhere official?

**Answer:** It is listed officially. Reco is a plugin with its own entry in the Claude plugin marketplace on claude.com, at `https://claude.com/marketplace/plugins/reco`. That entry carries the label "Anthropic verified", which is the exact wording the marketplace shows beside the plugin's name. The Reco listing also has a "Plugin source" field with a "View source" link.